**The Strict sandbox mode toggle in Claude Code Desktop**

The **Strict sandbox mode** toggle sits under **Settings > Code** or **Settings > Claude Code** in the Claude desktop app, whichever one you see. Turning it off is the first of two steps that let Claude build and run an iOS app in the iOS Simulator pane (public beta, macOS). The second step is to remove this entry from the `sandbox` object in any user, project, or local settings file that still sets it:

```json
"allowUnsandboxedCommands": false
```

Be aware of a side effect: with strict sandbox mode off, Claude can also retry shell commands outside the sandbox.